**New Look checkbox: what to do if it has no visible effect**

The **New Look** box (`claudeCode.newLook`) in the Claude Code VS Code extension changes the design of the chat panel and the sessions list once you run **Developer: Reload Window** from the Command Palette. If you checked the box, reloaded, and the design did not change, update VS Code and update the extension. After both updates, reload the window again.